To cut spend on Claude API responses, reach for a control that the model can see: effort, the setting for how much it thinks, calls tools and verifies. A tighter limit on response length is the wrong tool, because that limit is hidden from the model and cannot prompt it to be brief. Any turn that runs into the limit is thrown away while its tokens remain on the bill. The hidden per-response limit is `max_tokens`.